The first test issue of a neighborhood newsletter came out with a data structure where Claude's intro paragraph belonged, because the developer treated the reply's content as a string. He also wants to log how many tokens each issue consumes and has been estimating from character counts.

Both answers are in the response of `client.messages.create()` in the Anthropic TypeScript SDK. `message.content` is an array of blocks, so the code loops over it and reads `block.text` from the blocks whose `type` is `"text"`. `message.usage` reports the exact `input_tokens` and `output_tokens` for that request.

```typescript
const client = new Anthropic();

const message = await client.messages.create({
  max_tokens: 1024,
  messages: [{ role: "user", content: "Write an intro for our May newsletter." }],
  model: "claude-opus-5-6"
});

for (const block of message.content) {
  if (block.type === "text") {
    console.log(block.text);
  }
}
console.log(message.usage);
// shape: { input_tokens: 25, output_tokens: 13 }
```